A gym chain's agent sends class-waitlist reminders in two small-hours batches, local time. One Sunday in spring the 2 AM batch never ran, and one Sunday in autumn members received the other batch twice.

Both symptoms follow from how scheduled deployments work in Claude Managed Agents (beta header `managed-agents-2026-04-01`). A scheduled deployment creates an agent session whenever the wall clock in its `timezone` matches its cron `expression`. On a spring-forward day, a time that doesn't exist, such as 2AM, is skipped. On a fall-back day, a time that occurs twice fires twice.

When a missed or duplicate run is unacceptable, there are two fixes. The developer can move the schedule outside the 1-3AM local window, or express it in UTC. This `schedule` takes the first route, running at 4 AM:

```json
{
  "type": "cron",
  "expression": "0 4 * * *",
  "timezone": "America/New_York"
}
```